A platform engineer has cloned Anthropic's Long-Horizon Coding Agent Demo, which builds applications from GitHub issues on AWS Bedrock AgentCore, and has no cloud resources for it yet. Where does he begin? The first move is a local configuration file, copied from the example in the repository. In it he sets four values: AWS_PROFILE, AWS_REGION, VPC_ID and GITHUB_REPO. A single `make` target then provisions the infrastructure.

```bash
cp Makefile.local.example Makefile.local
# Edit Makefile.local: set AWS_PROFILE, AWS_REGION, VPC_ID, GITHUB_REPO
make deploy-infra
```

`make deploy-infra` deploys the demo's CDK infrastructure, made up of ECR, S3 buckets, CloudFront and IAM roles. Several outputs of that CDK deploy, including role ARNs and the previews bucket name, are later entered into GitHub as secrets and variables.